On Tuesday morning an incident response agent follows one set of Agent Skill instructions, and by afternoon it follows another, though nobody redeployed the application. The likely cause is a missing `version`. Claude API requests that leave it out use the latest version of the Skill, so an upload from anyone in the workspace takes effect in production right away. The fix is to pin every production Skill to a specific version.